A scheduled job that writes tide-and-surf reports with the Claude API fires only once a day, at dawn. Its developer completed keyless setup in the Claude Console at noon, and the final screen waited a while and then gave up. He wonders whether he has to start over.

Nothing was lost. In the **Connect workload** wizard for Workload Identity Federation, the last step creates the issuer, the service account and the federation rule, then listens for 15 minutes for a successful token exchange. An exchange happens when the workload trades its identity provider's JWT for an Anthropic token, and the workload has to trigger one inside the window to confirm the setup.

When the window elapses, all three resources persist. He can open the federation rule's detail page, rerun the test from there, and launch the surf-report job by hand while the Console is listening.